# Worked Example: A Morning Slack Digest in Claude

Priya leads a small team and has the new Claude experience, which merges Claude Cowork and chat, on her Max plan. She wants a recap of team messages each workday.

**Step 1: Connect the app.** She opens Customize > Connectors and connects Slack. Connected apps, a group that can also include Google Drive, Gmail, and Microsoft 365, work while Claude carries out a task, so Claude can pull the material it needs along the way.

**Step 2: Ask for a schedule.** In an ordinary conversation she writes: "Every weekday at 8 AM, summarize new messages in my team's Slack channels." Claude can run a task on a schedule like this one. Because scheduled tasks can run in the cloud, the digest can keep coming on mornings when her computer is off.

**Step 3: Guard a tool she cares about.** Priya wants to approve one particular connector tool every time Claude uses it, so she sets that tool to "Always ask." Claude is built to ask before each use of a tool with that setting.

**Step 4: Follow along from her phone.** Later, at her desk, she starts a separate task asking Claude to find last quarter's board deck in Google Drive, which she has also connected, and summarize what changed since. The task appears in Claude Mobile too. On the train she checks its progress, answers a question Claude has raised, and redirects the summary toward budget changes. She could also have begun the task on the phone, with Claude continuing the work in the cloud.